**Q: Exact model ID strings that support Claude prompt caching, please. Building an allowlist.**

These IDs are listed as supporting prompt caching, the feature that reuses cached prompt prefixes through `cache_control`:

- **Fable:** `claude-fable-5-2`, `claude-fable-5-1`, `claude-fable-5`
- **Mythos:** `claude-mythos-5-2`, `claude-mythos-5-1`, `claude-mythos-5`, `claude-mythos-preview`
- **Opus:** `claude-opus-5-6`, `claude-opus-5-5`, `claude-opus-5`, `claude-opus-4-8`, `claude-opus-4-7`, `claude-opus-4-6`, `claude-opus-4-5-20251101`
- **Sonnet:** `claude-sonnet-5-6`, `claude-sonnet-5-5`, `claude-sonnet-5`, `claude-sonnet-4-6`
- **Haiku:** `claude-haiku-5-5`, `claude-haiku-4-5-20251001`

That makes 20 in total. Copy the strings exactly, because two of them, the IDs for Claude Opus 4.5 and Claude Haiku 4.5, end in a date suffix while the other 18 do not. Claude Mythos 5.2, Mythos 5.1 and Mythos 5 have limited availability.